With `allow_mcp_servers` off, a `limited` Claude Managed Agents (beta) environment checks MCP server hosts against `allowed_hosts`. Session creation is rejected if any MCP server's host is missing from that list. The identical check runs whenever a session update changes `mcp_servers` (Java, PHP: `mcpServers`; C#: `McpServers`; Go: `MCPServers`). Add only hosts of MCP servers that you operate or trust, because code in the sandbox can reach each listed host too.